**A `text` block ahead of a `tool_use` block**

A `tool_use` block, which carries `id`, `name` and `input`, is often not the first item in an assistant message from the Claude Messages API. When the call isn't forced, Claude models such as Claude Opus 5.6 frequently comment first in a `text` block. A forced response starts with `tool_use` instead.

```json
{
  "role": "assistant",
  "content": [
    {"type": "text", "text": "I'll help you check the current weather and time in San Francisco."},
    {"type": "tool_use", "id": "toolu_01A09q90qw90lq917835lq9", "name": "get_weather", "input": {"location": "San Francisco, CA"}}
  ]
}
```